`secp384r1` is the elliptic curve of the certificate authority (CA) that you create when replacing your own CA for a Claude Enterprise MCP tunnel. The OpenSSL command below uses named-curve encoding and SHA-384, and produces a self-signed CA valid for 1825 days. Run it in a new, empty directory; it writes `ca.key` and `ca.crt` under `umask 077`. Use this CA for one tunnel only.

```bash
(umask 077; openssl req -x509 -newkey ec -pkeyopt ec_paramgen_curve:secp384r1 \
  -pkeyopt ec_param_enc:named_curve -nodes -sha384 -days 1825 -keyout ca.key -out ca.crt \
  -config <(printf '%s\n' '[req]' prompt=no distinguished_name=dn x509_extensions=ca \
    '[dn]' 'CN=MCP Tunnel CA' '[ca]' basicConstraints=critical,CA:TRUE,pathlen:0 \
    keyUsage=critical,keyCertSign,cRLSign subjectKeyIdentifier=hash))
```